**Q: Is there an official way to use Claude inside Google Docs, Sheets, or Slides? And do I need an Enterprise plan for it?**

Yes, there is, and no, Enterprise isn't required. On October 6, 2026, Anthropic announced that Claude for Google Workspace was in public beta on all paid Claude plans. Claude for Google Workspace is an add-on that brings Claude into Google Docs, Google Sheets, and Google Slides, so you can work with Claude directly in the file you already have open. The availability announced that day covered every paid plan, and the product's status was public beta.